Directory and Claude Meetings (beta) are two pages in Claude Enterprise Organization settings, each with its own requirement for custom roles. The Directory page requires the Directory management admin permission at Manage. The Claude Meetings page requires Owner access (Manage), the beta permission that gives a custom role an Owner's admin permissions. Members holding the built-in Admin role can't open the Claude Meetings page.